An AI diligence statement is an author's acknowledgment of AI's role in their work, and it should include five elements:

1. What AI assisted with.
2. Which AI tool was used, for example Claude.
3. What the author reviewed, and their general involvement.
4. What the author changed.
5. Who is responsible for the final output.